**Q: My app sends some requests to Claude 4 models and some to older Claude models. Can I use one text editor tool definition for both, and which has more features?**

Features aren't the deciding factor here. The text editor tool on the Claude API is model-keyed, so the model you target determines the version:

- Claude 4 and later models: `text_editor_20250728`
- Earlier models: `text_editor_20250124`

In an app that mixes model generations, select the `type` string per request, in the same place where you select the model. You won't have to switch beta headers, since neither version needs one. Both are client tools, where Anthropic defines the schema and your application executes the calls.